**Response of Update Organization Webhook Endpoint**

Update Organization Webhook Endpoint in the Claude API returns a `BetaOrganizationWebhookEndpoint` object on a 200 response:

```json
{
  "id": "id",
  "created_at": "2019-12-27T18:11:19.117Z",
  "description": "description",
  "disabled_reason": "disabled_reason",
  "enabled_events": [
    "external_key.failed"
  ],
  "name": "name",
  "state": "disabled",
  "updated_at": "2019-12-27T18:11:19.117Z",
  "url": "url"
}
```

The object represents a webhook endpoint owned by the organization rather than a workspace. The operation is in beta and requires `anthropic-beta: webhooks-2026-10-07`. Anthropic turns it on per organization, and it is unavailable to organizations with HIPAA readiness enabled.